`content_too_large` is a possible outcome when the Claude API's web fetch tool receives content that is neither text, HTML nor PDF, a ZIP file being one example. The error can be returned if the API estimates that the content is too big for what remains of the context window. Fetches made from dynamic filtering skip this check. Dynamic filtering, in which Claude runs code to filter fetched content before it enters the context, needs `web_fetch_20260209` or later.